**We want to keep using our LLM gateway with Claude Code but have dynamic workflows disabled there as well. Is there a setting for that?**

Yes. Set `disableWorkflows` to `true` in a managed settings file or MDM policy:

```json
{
  "disableWorkflows": true
}
```

This key is needed because turning off dynamic workflows on the Claude Code admin settings page (claude.ai/admin-settings/claude-code) doesn't stop developers from running them in sessions where `ANTHROPIC_BASE_URL` points at a gateway. If your organization delivers managed settings from several places, such as a file plus server-managed settings, put `disableWorkflows` in each of them.